**Inspecting MCP servers from Claude**

Monitoring Model Context Protocol (MCP) servers can mean listing them, retrieving one, checking its domain or viewing its events. One Claude marketplace plugin has a tool named for each: `list_servers`, `get_server`, `get_server_domain` and `list_server_events`. Two more server tools are named for breakdowns, `get_server_client_breakdown` for clients and `get_server_tool_breakdown` for tools. A seventh tool, `get_observability_overview`, is named for an observability overview. All seven come from Manufact, the plugin whose marketplace tagline reads "Deploy and monitor MCP servers".